**How do I get the Agent Proxy key into its file without it showing on screen?**

Use a key script. On the VM of the self-hosted Agent Proxy (public beta, for Claude Code runners), save it as `/usr/local/sbin/save-agent-proxy-key`, owned by root at mode 755:

```bash
#!/bin/bash
set -eu
KEY_FILE=/etc/agent-proxy/agent-proxy-key
[ -t 0 ] || { echo 'Run this in a terminal' >&2; exit 1; }
[ -f "$KEY_FILE" ] && [ -w "$KEY_FILE" ] || { echo "Can't write $KEY_FILE" >&2; exit 1; }
read -rs -p 'Agent proxy key: ' KEY
echo
[ -n "$KEY" ] || { echo 'No key entered' >&2; exit 1; }
printf '%s' "$KEY" > "$KEY_FILE"
echo Saved
```

Start it in your own terminal, and wait for `Agent proxy key:` before issuing the key:

```bash
sudo -u agent-proxy bash /usr/local/sbin/save-agent-proxy-key
```

Check `sudo -l` first. It should list `use_pty`. If it lists `log_input`, `log_ttyin`, or `LOG_INPUT`, `sudo` can record the key, so sign in as root without `sudo` and replace `sudo -u agent-proxy` with `runuser --pty -u agent-proxy --`.